Tracking launches in Anthropic's Claude for Legal relies on connectors to the customer's workspace in common work-tracking tools. Asana pairs launch tracking with project tracking, whereas Atlassian (Jira) and Linear pair it with issue tracking. The one plugin listed for these three MCP connectors, which link Claude to outside systems, is `product-legal`.